Something has to loop over the test inputs and call the Claude application on each one. A team might handle that with a command-line tool, fold it into a pytest suite, or pick whatever else suits the stack they already use. Most often a plain Python script does the job. Whichever form it takes, this piece is called the runner, one of the three parts of an eval built with the `claude-api` skill's `/claude-api build-eval` command.